**Does Claude Tag only answer with text messages, or can it hand back real deliverables?**

It can do both. Claude Tag, which is Claude working inside your team's Slack channels, posts each session's result in the thread where you asked, and it picks one of four forms to fit the work:

- **A reply:** an answer, list, or summary as a Slack message, for questions and short results.
- **A file or chart:** attached to the thread, for data, images, and generated documents.
- **A page kept current:** a reply, file, or chart edited in place over time, for digests, indexes, and standing reports.
- **A hosted page:** a web page published on claude.ai and linked in the thread, for dashboards, prototypes, and reports.